**Q: Our session timeline UI assumes that a tool call and its result sit next to each other. Does that survive async tools in Claude Managed Agents?**

A: The event types survive, but the adjacency doesn't. A tool call that runs in a session with async tools (beta) emits the same types of events as it would in any other Managed Agents session, so your UI already knows how to render them.

What changes is the order. Because the agent keeps working while a call runs, events from its other work can land between a call and that call's result. A slow deploy call might be followed by the agent's reply to a new message, with the deploy's result appearing only afterward. Rework the timeline so that it doesn't depend on the two being neighbors. The scripts that make the calls never appear as events.